**Escape doesn't close Claude's question in vim mode**

*Claude asked me a question in Claude Code, I moved to the `Other` row, changed my mind and hit Escape. The question stayed open. I have vim mode on, if that matters.*

It does matter. In vim mode, the `Other` row begins in INSERT mode whenever it gains focus, with screen reader mode as the exception. Escape in that row does not cancel the question immediately: it puts the row into NORMAL mode, or it discards a vim command you had partly typed. Once the row is in NORMAL mode, press Escape again and the question is cancelled. So coming from INSERT mode, expect two presses: one to change mode and one to cancel.